A grant-finding tool for nonprofits sometimes needs a long time to answer one question. Its author has instrumented the Anthropic SDK, and the trace shows the Messages API request, but nothing about what happened inside it. The tool depends on server tools and on a donor database reached through the MCP connector.

Those steps are carried out by the Claude API, so OpenTelemetry SDK tracing alone does not record them. API tracing does: it shows each model run within a request, server tools run by the API, and MCP connector tools run by the API. Someone with the Admin permission sets it up by adding a destination in the Claude Console or with the Admin API. It is supported on the Claude API, Claude Platform on AWS, and Claude Models on Google Cloud (Anthropic managed).